Rosa teaches a course on secure server software and wants a short list of the ways individually sensible settings can undermine each other.

One such list appears in the Configuration Interaction Audit, stage 3 of the attack-surface-analysis skill in the Claude Security plugin for Claude Code. It gives Claude eight interaction patterns to check: fallback downgrade (a compat path skips a strict check), master-switch shadowing (a broad off neuters a narrow on), normalization override (one option rewrites another during loading), precedence override (one of two sources silently wins), mode crossover (debug, test or maintenance options weaken enforcement), split enforcement (a second entry path lacks the check), limit bypass (an alternate path lacks the limit) and feature collision (one feature breaks another whose code stays reachable).